**I'm new to Claude and I've got a debate soon. What exactly do I type to get one of those practice simulators?**

Cover four things in your request to Claude. State the debate topic, share any arguments you have already run into, ask Claude to create an interactive simulator, and say that you want performance feedback after each round. A request might read: "My debate topic is whether cities should ban cars downtown. I've already heard the argument that it hurts small shops. Create an interactive simulator where I can practice, and give me performance feedback after each round." Claude can then build the simulator as an artifact, an interactive tool you use to test your responses.